**Q: Aren't session budgets just task budgets under another name? I'd like a dollar cap on my Messages API loop.**

They're separate features. A session budget belongs to Claude Managed Agents (beta). It is a hard cap on a single session, in US dollars written in cents, and the platform enforces it by no longer issuing model requests once the cap is reached.

A task budget belongs to the Messages API. It is denominated in tokens and is advisory: the model uses it to self-regulate within one agentic loop.

Session budgets aren't available on the Messages API, so you can't attach one to your loop. Task budgets are the alternative there, provided you treat them as advisory token guidance and don't rely on them as an enforced dollar limit.